**Message Threads on the Claude API: How They Shrink Requests**

Message threads are a Claude API feature that Anthropic announced in public beta on November 2, 2026. They are aimed at long conversations and agent loops, where the same exchange continues over many turns. The idea is that each turn sends only the new messages, so requests are smaller and the time to first token is lower. Time to first token is the delay between sending a request and receiving the first piece of the response.

A thread works in two stages. The opening request carries the full conversation, and sending it starts the thread. Every request after that carries two things: the messages that are new since the last turn, and the ID of the previous response. The earlier history is left out of those later requests.

Claude Code already uses the feature, and Anthropic has message threads switched on by default for most Claude Code users. Anthropic's changelog entry of November 2, 2026 also gave a measurement from Claude Code: for requests containing 500K to 1M tokens, the median time to first token dropped by about 35%. That figure has three conditions attached. It comes from Claude Code, it covers requests in the 500K to 1M token range, and it describes the median. Anthropic gave it as an approximate number.